Priya teaches yoga and plans her class schedules with Claude Pro. She is deciding whether to let her conversations help make the assistant better, but a fitness app once flooded her with ads after she shared details, and she wonders whether the same will follow here.

Anthropic states that it won't. For consumer products such as Claude Free, Pro and Max, chats and coding sessions that a user allows Anthropic to use serve solely to make Claude better for everyone. Anthropic does not use such personal data to contact people, to build profiles about them, to try to sell or market anything to them, or to sell the information itself to any third party. The same four commitments apply to personal data that ends up incidentally in Claude's training data. Priya can make her choice knowing that marketing, profiling and resale are excluded uses.